# README: credentials for the activity collector

This collector reads the Activity Feed of the Claude Compliance API for a Claude Enterprise tenant and calls nothing else. Its Compliance Access Key therefore carries only `read:compliance_activities`.

## Pick the coverage first

Coverage is set when the key is created.

| Goal | Key | Created at |
| --- | --- | --- |
| One organization's events | Single-organization key | claude.ai API settings page |
| Events for the parent organization and all linked organizations | Parent-organization key | admin.claude.com, under Centralized Management |

## Create a single-organization key

Ask the organization's primary owner or an organization owner to sign in to claude.ai and open `claude.ai/admin-settings/api-access`. In the **Keys** section, they click **Create key**, supply a name, select the scope, and click **Create**. The complete secret, which starts with `sk-ant-api01-`, is displayed once and should go straight into the secrets manager.

If they see no **API** page under **Organization settings**, or no compliance scopes to choose, check two things: whether their role can create Compliance Access Keys, and whether the Compliance API has been enabled for the organization.

## Export it

```bash
export ANTHROPIC_COMPLIANCE_ACCESS_KEY=sk-ant-api01-...
```

This is the variable that the Compliance API cURL examples read. Never commit the value or write it into SIEM forwarder configuration.

A Console Admin API key goes in a variable of its own, so that it does not replace the key above:

```bash
export ANTHROPIC_ADMIN_KEY=sk-ant-admin01-...
```

To call the Activity Feed with that key, change the cURL command to use `$ANTHROPIC_ADMIN_KEY`.